Six browser tabs, two terminal windows and a spreadsheet are what it takes for one engineer to review an experiment on a bird-identification chat assistant. He would like the score history, the old and new conversations and the edit itself in a single place.

The full viewer in the claude-api skill's hill-climbing workflow (`/claude-api hillclimb`) produces that. Running `shared/evals/report/build-report.mjs` with `node` or `bun` on `.claude/hillclimb/<flow>/` writes one self-contained `report.html` into the flow directory, holding:

- an exec-summary table
- trend charts
- side-by-side transcript comparison
- the per-round diffs

These views depend on `build-report.mjs` being on disk under the skill's base directory. Without it, the lite builder is used, and it offers a summary table and per-case rows with trace links. In both cases the build waits until the round's eval runner has exited.